**Suppose a Plugins API error arrives with an `error_code` my client has never seen. Should it crash loudly so we notice?**

It should fall back to the HTTP status. The list of codes in the Claude Enterprise Plugins API isn't closed, and new ones might be added. Handle an unfamiliar code exactly as you handle the status of the response that carried it.

In practice, look at `error.details.error_code` first and run specific handling for codes you know, such as `scan_pending` or `plugin_name_taken`. For anything else, use your general path for that status: an unknown code on a 400 is handled like any 400, and an unknown code on a 503 like any 503, which means retrying with backoff only when the request is safe to repeat.